**Three contrasts in TAMKO's use of Claude**

David Humphreys, Chairman and CEO of the roofing maker TAMKO Building Products, described his company's AI work to Anthropic. His account contains three comparisons.

*Per-plant connections and shared connections.* TAMKO used the Model Context Protocol (MCP) and Retrieval Augmented Generation (RAG) to connect Claude to its information: SAP, Salesforce, the SharePoint libraries holding manuals and procedures, and the systems recording plant sensor data. The first approach built these connections plant by plant. With the plants having so much in common, that path would have taken too long. The approach that replaced it was a set of six shared connections for the entire company.

*A lookup tool and a tool that advises.* Humphreys separates two ways of working with AI by how much it knows about the business. "When AI knows your plants, you stop telling it what to do. It starts telling you," he said. He tells other CEOs that the shift comes from training people, building their trust, and teaching Claude the specifics of the business, because that is when it "stops being a lookup tool and starts telling you how to run."

*TAMKO and its larger rivals.* The company's competitors include firms many times its size. Humphreys attributes TAMKO's staying competitive to 25 or 30 years of using automation and data. He says Claude now allows analysis of complexity in TAMKO's manufacturing systems that would have required many people working for years, if it could have been done at all.